A newsroom research chat shows Claude's reply word by word as it is produced. Footnotes appeared when the developer waited for complete replies, but vanished after the move to live output. The handler collects only text fragments.

Citations work with streaming in the Claude Messages API, and they have their own delta type. A delta is an incremental update to a content block, carried in a `content_block_delta` event. Text comes as `text_delta`, and citations come as `citations_delta`. Each `citations_delta` contains a single citation, which belongs in the `citations` list of the current `text` content block.

The handler therefore needs a second branch. When an event's `delta` has `"type": "citations_delta"`, it takes the `citation` object and appends it to the list for the block being built. Appending matters because one delta never delivers a whole list.